**Can I define a subagent on the fly when launching Claude Code? The definition is getting long, so loading it from a file would be nice too.**

Both are possible with `--agents`, which defines custom subagents dynamically from JSON. The inline form looks like this:

```bash
claude --agents '{"reviewer":{"description":"Reviews code","prompt":"You are a code reviewer"}}'
```

That object creates a subagent named `reviewer`, with a `description` and a `prompt`.

The file form has two conditions. You must run with `--print` (`-p`), and you need Claude Code v2.1.281 or later. When both hold, the value of `--agents` can be the path to a JSON file holding the same object:

```bash
claude -p --agents ./agents.json "query"
```

An invalid value can make Claude Code exit at startup with an `Invalid --agents configuration` error.